A dental practice administrator named Tomás suspects that spending with one supply company has crept up. He wants to pull everything tied to that supplier and see the total for the last quarter.

The Melio plugin for Claude handles this kind of search for people whose bills and payments are in a Melio account. It looks up bills and payments by four criteria: vendor (the business being paid), amount, status, or date. It also shows totals for whatever time period the user chooses. Tomás could ask Claude for the payments to that supply vendor, then ask for the total over the three months he cares about. The results appear as cards directly in the chat, a format meant to let him review the details at a glance.